Moving the cursor and submitting a message can be handled by two separate layers in Claude Code. Component-level actions like message submission or toggling todos belong to keybindings. Cursor movement, motions and modes at the text input level belong to an optional editing mode that works independently of them, and most Ctrl+key shortcuts travel through it to the keybinding system. That editing layer is vim mode, enabled by opening `/config` and changing the Editor mode setting.